**Does a contract have to satisfy several parts of the Material Contract definition before the material-contract-schedule skill lists it?**

No, one is enough. According to the material-contract-schedule skill in Anthropic's corporate-legal plugin, the definition of "Material Contract" in the purchase agreement controls and is the test. The definition is made up of prongs, meaning separate criteria such as a dollar-value threshold or a change-of-control provision. The skill tells Claude to apply it mechanically: every contract that meets any prong in the purchase agreement's definition goes on the schedule. A contract that meets only a change-of-control prong, for example, is listed just like one that meets both that prong and a value prong.